**Same company and format, new content**

Two generated test cases for a support chatbot prompt shared their setting and layout while differing in substance. Both described the invented Acme Corporation in policy sections of questions and answers. The first had free standard shipping from $50 and a question about Rocket Skates; the second had free standard shipping from $75 and a question about Anvil Boots. This was the result in the Claude Cookbook notebook "Generate synthetic test data for your prompt template" (Python, `claude-sonnet-5-5`) of reusing the same plan, `planning_text`, and passing the first case in the example list `USER_EXAMPLES` to the helper `get_test_data`.

```python
result = get_test_data(prompt_template, USER_EXAMPLES, planning_text)
```